Three endpoints, `/v1/sessions`, `/v1/environments` and `/v1/agents`, fall under the data handling terms of Claude Managed Agents (beta). A session holds state, and its transcript remains stored until someone deletes it. Managed Agents, along with its cron-based scheduled deployments, is therefore not eligible for zero data retention (ZDR), apart from self-hosted Managed Agents under Legacy ZDR. None of its sub-features is eligible for HIPAA either.